**`invalid_request_error` on a resume attempt**

`invalid_request_error` is the type of the 400 responses that Resumable Messages, a beta on Claude Platform, returns when the Claude API can't resume a turn. The API reports the error and does not begin the turn over. Each of these 400 responses includes a code in `error.details.error_code`, such as `resumption_request_changed` or `resumption_token_unusable`, and that code identifies the cause.